A database administrator is re-running a March outage to see how Claude would have handled it. The old thread ends with the root cause spelled out, and she asks herself how much of it to paste in.

None of the thread, under the replay protocol in Anthropic's On-Call Kit (`eval/replay.md`). Step two, "Blind the input," limits each holdout (a resolved incident the playbooks were not mined from) to what was knowable at detection time: the triggering alert or the first message. The thread and the resolution stay out.

Step three, "Run live," invokes the `triage` skill read-only against real connections. In the kit, a skill is a markdown instruction file that tells Claude how to do one job, here triaging an alert. The run produces the diagnosis exactly as it would have been posted, and that text is what gets graded afterward.